**Q: I keep seeing "tripwire" tests mentioned in anthropic-sdk-rust. My reading is that they don't test behavior at all and just catch drift from the spec. Is that right?**

Yes. The repository's CLAUDE.md says a tripwire test asserts no behavior. It compares a hand-written list with the generated type the list was derived from, and it fails when the spec changes one without the other. Its failure message or comment names the hand-written code to update.

The compiler or type checker can serve as the tripwire, so a list it already checks against the generated type needs no test. The file calls tripwires a stopgap. The goal is for the generator to emit anything that depends on generated output, and each tripwire goes away once it does.